Computer Use Best Practices is a pedagogical, native-macOS reference implementation of a computer-use agent, published in Claude Quickstarts (GitHub repository anthropics/claude-quickstarts). It differs from the Computer Use Demo in the same collection, which is containerized: Computer Use Best Practices runs directly against the macOS desktop. The repository's README attaches a warning to that fact, in the words "run it in a VM!"